**Background sessions and the approval deadline**

A Claude Code background session handles `dialogExpiry`, the deadline for answering the approval dialog on a held cross-session message, differently from an ordinary terminal session. While no terminal is attached, Claude Code leaves the dialog open past the deadline. Once you attach, the dialog gets a full deadline period, five minutes by default. If it's still unanswered after that period, Claude Code closes it and drops the message.